`attemptRejoin()` brings the Zoom plugin's example Linux Meeting SDK bot (anthropics/knowledge-work-plugins) back after a disconnection. It passes the cached meeting number, password, OBF token and bot name to `joinMeetingWithRetry`. The OBF token lets the bot join "on behalf of" a user. If it has expired, a fresh one should be fetched from the REST API first, but the sample leaves that step as a TODO.

```cpp
if (isOBFTokenExpired()) {
    cout << "[RECONNECT] OBF token expired, fetching new one..." << endl;
    // TODO: Call REST API to get fresh OBF token
}

bool success = joinMeetingWithRetry(
    cachedMeetingNumber,
    cachedPassword,
    cachedOBFToken,
    cachedBotName
);

if (!success) {
    cerr << "[RECONNECT] Rejoin failed" << endl;
    cleanup();
    notifyFailure("Reconnection failed");
}
```